**Compliance API, Security posture endpoint, 404 response: free or counted?**

It is counted twice over in three cases. The 404 uses a request from the shared Compliance API limit (600 requests per minute per parent organization) and also one from the Security posture endpoint's own lower limit when:

- Security posture isn't available to the organization you requested.
- The Security posture page has been turned off for that organization.
- The endpoint doesn't serve that organization.

Compare that with a 403 for a missing scope on the same endpoint, which uses no quota because scope is checked before the rate limit. Repeatedly requesting an organization that returns one of these 404s spends both budgets on each call.